**Possible bug report: a teammate with the Workspace Limited Developer role ran `ant auth login` and could do things that the Claude Console blocks for him. Is that a hole in Claude Platform?**

That behavior is by design. Whether he uses an API key or `ant auth login`, a Workspace Limited Developer has the same access as a Workspace Developer. The restrictions apply only to the Console's interface.

Their purpose is modest: they help keep members from seeing session content by accident. They are not a security control, so don't rely on the role to protect data from someone who belongs to the workspace. When you review assignments through the Admin API, the role appears as `workspace_restricted_developer`.